**Q: New to MCP here. When a server asks my app to run a prompt through a model, can the app just do it silently?**

The feature you're describing is Sampling, in which a server requests an LLM completion through the client. The security considerations in Model Context Protocol version `2026-07-28` say clients SHOULD implement user approval controls for these requests, so silent execution goes against the recommendation.

No particular interface is mandated. Applications SHOULD make requests easy to review, let users view and edit prompts before sending, and present generated responses for review before delivery. A human SHOULD always be able to deny a request.

Since you're starting fresh, be aware that Sampling is deprecated as of `2026-07-28` and new implementations SHOULD NOT adopt it.